`/create-docker-mcp-tunnel`, the command of Anthropic's mcp-tunnels plugin, leaves two setup steps to the user in the Claude Console. First, the user creates the tunnel and copies its domain. Later, the user uploads `ca.crt` to register the CA (certificate authority), and the tunnel then goes Active. The tunnel's token is kept out of the chat and is placed in a locked-down, gitignored `.env` file.